A backend developer at a game studio wants the complete release history of a long-lived Claude plugin. He tried adding a page number such as `page=2` to his request, the way other services he knows work.

List Plugin Versions in the Claude Plugins API paginates with tokens instead. Each response has a `next_page` field, which is either a string token or null. To get the following page, he sends that token as the `page` query parameter, whose maximum length is 2048:

```bash
curl "https://api.anthropic.com/v1/organizations/plugins/$PLUGIN_ID/versions?page=page_MjAyNi0wOS0xNlQxNDowNTowOVo" \
    -H 'anthropic-version: 2026-10-21' \
    -H "Authorization: Bearer $ANTHROPIC_API_KEY"
```

His loop omits `page` on the first request, then repeats for as long as `next_page` holds a token rather than null. The Plugins API is limited to Claude Enterprise organizations; Claude Platform (Claude Console) organizations and those with HIPAA readiness enabled cannot call it.